Code ownership, meaning who the prompt says a code base belongs to, is something Claude Fable 5.2 watches closely. In Anthropic's testing on small coding tasks, a prompt that was silent on ownership or described the code as someone else's led the model to add to the existing structure, even where that duplicated code. A prompt that called the code base the model's own had a different result: it often consolidated duplicated code and sometimes made related fixes nobody had requested.